"Claude Cowork Agent" is not an allowed label for a product built on Claude Managed Agents (beta), and neither is the shorter "Claude Cowork". The branding guidelines list both under the names that partners may not use when they reference Claude. Adding "Agent" to the end therefore does not make the name acceptable. Claude Cowork is also named among the Anthropic products that a partner's product should not appear to be.